**`echo "$server"` gives me a blank line. Did my self-hosted Claude Managed Agents Deployment get deleted?**

Check your cluster before assuming that. When the variable comes back empty, the thing to verify is that `kubectl` points to the right cluster.

On Kubernetes, the server Deployment of self-hosted Claude Managed Agents lives in the `cma-server` namespace and carries the label `anthropic.com/role=server`. This lookup finds it by that label and stores its name:

```bash
server=$(kubectl -n cma-server get deployment -l anthropic.com/role=server -o jsonpath='{.items[*].metadata.name}')
echo "$server"
```

Once `kubectl` targets the cluster that runs the product, run both lines again. Stay in that terminal afterward, because commands such as `kubectl -n cma-server logs job/$server-migrate` depend on `$server` being set.